A JWT presented to an Anthropic federation rule has its `aud` claim checked whether or not the rule configures an audience. By default the claim must equal the audience that Anthropic expects for the issuer. To override the default with another value in the Anthropic Terraform provider, set `audience` inside the `match` block of `anthropic_federation_rule`. The comparison is an exact one, and a token whose `aud` is an array passes if any of its elements equals the configured string.